`POST /v1/organizations/users/{user_id}/sign_out` is a beta Admin API endpoint for Claude Enterprise organizations. It signs a member out of Claude on every browser and device while leaving them in the organization. The request needs an Enterprise Admin API key with the `write:members` scope. Typical uses are a lost or stolen device, a security incident, and an account investigation in which the decision to remove the member hasn't been made yet.